**Which credential Claude Code uses behind a Bedrock proxy**

After a user signs in with an OpenID Connect provider in Claude Desktop on 3P (version 2.7032.0 or later) and launches a Claude Code session from the app, that session shares the app's connection details. Its requests go to the proxy in front of Amazon Bedrock that the app already uses, and they rely on the user's existing token. Under identity provider sign-in, Claude Code gets that token as `AWS_BEARER_TOKEN_BEDROCK`.